**I'm replacing the public sample API key on self-hosted Claude Managed Agents. How do I check whether someone abused it?**

Capture the logs before you restart the server, because the restart erases them and you need them to check for misuse.

On Kubernetes:

```bash
kubectl -n cma-server logs -l anthropic.com/role=server --prefix --tail=-1 > incident.log
```

On Docker Compose, in the running release's Compose directory:

```bash
docker compose logs --no-color > incident.log
```

In case someone did use the sample key, revoke any environment key that you don't recognize, and check your agents and vault credentials for changes. The replacement is required when upgrading from 0.17.0 or earlier with `<pick-a-strong-server-api-key>` still set.